**Stable status of Claude's tool-definition feature**

Defining tools covers three tasks: specifying a tool's schema, writing its description, and controlling when Claude calls it. The feature is stable on each platform where it is offered:

- Claude API
- Amazon Bedrock
- Amazon Bedrock (bedrock-runtime)
- Claude Platform on AWS
- Claude Models on Google Cloud (Anthropic managed)
- Claude Models on Google Cloud (Google managed)
- Microsoft Foundry

None of these seven carries a beta label for this feature.